Claude Sonnet 4.5 and Claude Haiku 4.5 launched about two weeks apart in 2025. Sonnet 4.5 came first, on September 29, 2025, and Anthropic described it then as its best model for complex agents and coding. Haiku 4.5 was released on October 15, 2025 as the fastest and most intelligent Haiku model at that time. Anthropic called Haiku 4.5 ideal for real-time applications, high-volume processing, and cost-sensitive deployments requiring strong reasoning.